**Self-hosted environments on Claude Models on Google Cloud (Anthropic managed)**

Claude Models on Google Cloud (Anthropic managed) supports self-hosted Claude Managed Agents (beta) environments, provided you write the worker yourself. The worker is the process that claims queued work and executes tools on your infrastructure. The pre-built options, `ant beta:worker` and the Python, TypeScript and Go SDK helpers, don't support this platform, so your worker calls the Environments Work endpoints directly.